**client-review skill notes on closing, records and compliance**

The Important Notes of the `client-review` skill, in the meeting-prep-agent plugin of Anthropic's anthropics/financial-services repository, set three requirements on follow-through. A client meeting should always end with clear action items and next steps with dates. Meeting notes must be documented, along with any changes to the Investment Policy Statement (IPS). All materials have to comply with firm policies and regulatory requirements.